**Quick cheat sheet, please: client-error exception names for Claude in Python and TypeScript?**

Both SDKs use identical names for 4xx responses. In Python they live in the `anthropic` package, and in TypeScript they are properties of `Anthropic`, so a 404 is `anthropic.NotFoundError` in one and `Anthropic.NotFoundError` in the other.

| Status | Class |
| --- | --- |
| 400 | `BadRequestError` |
| 401 | `AuthenticationError` |
| 403 | `PermissionDeniedError` |
| 404 | `NotFoundError` |
| 409 | `ConflictError` |
| 413 | `ContentTooLargeError` |
| 422 | `UnprocessableEntityError` |
| 429 | `RateLimitError` |

A 4xx missing from the table, such as 402, has no class of its own. For that, catch `APIStatusError` in Python or `APIError` in TypeScript and compare the status.